The developer behind a moving company's truck-assignment server is about to rewrite its request handlers, because every call from Claude comes back "not found". The connection to Anthropic is fine and no handshake errors appear.

That leaves the third checkpoint of a Claude Enterprise MCP tunnel: the proxy's routing to the MCP server. Here the proxy writes one of two things, either `request completed` carrying the server's status, or a proxy error. Read them on Helm with:

```bash
kubectl -n mcp-tunnel logs -l app.kubernetes.io/component=gateway -c mcp-proxy --prefix --tail=-1 --since=15m
```

A `404` can mean that the connector URL has the wrong path, so compare that URL with the path the truck-assignment server actually serves before changing code. A wrong path is one possible cause, not a certainty. For a `421` or a redirect, use the "Proxy errors" reference, which covers both.